**Calling Update Compliance Settings with curl**

The Update Compliance Settings endpoint of the Claude API, `POST /v1/organizations/compliance_settings`, can be called with curl to enable the Compliance API. The call below sends the API key from `$ANTHROPIC_API_KEY` as a bearer token and sets `state` to `enabled` in object form. The `anthropic-version` header is optional for this endpoint.

```bash
curl https://api.anthropic.com/v1/organizations/compliance_settings \
    -H 'Content-Type: application/json' \
    -H 'anthropic-version: 2026-10-21' \
    -H "Authorization: Bearer $ANTHROPIC_API_KEY" \
    -d '{
          "state": {
            "type": "enabled"
          }
        }'
```